Where does a spreadsheet end up when the assistant made it with a tool and the user did not upload it? The Claude Compliance API has a dedicated array for files the assistant created through tool use during a conversation, which also covers PDFs and slide decks. A Claude Enterprise organization calling Get chat messages (`GET /v1/compliance/apps/chats/{chat_id}/messages`) finds them under `generated_files` on the message. User attachments are listed in `files` and versioned documents in `artifacts`. Any of the three arrays may be `null`.